A data engineer processes warranty forms with the Claude API. She told Claude to write `<CANNOT_REVIEW>` when a form is unreadable and listed that marker in `stop_sequences`, the parameter for strings that halt generation. Now some replies come back very short, and she has been guessing from their length whether the early exit happened.

The response states it directly. When a string registered in `stop_sequences` halts generation, `stop_reason` is `stop_sequence`, which shows that the sentinel fired. A response cut off at the token ceiling reports `max_tokens` instead. In Anthropic's Python SDK, with her own `MODEL`, `system` and `messages`:

```python
r = client.messages.create(
    model=MODEL,
    max_tokens=4096,
    stop_sequences=["<CANNOT_REVIEW>"],
    system=system,
    messages=messages,
)
if r.stop_reason == "stop_sequence":
    print("sentinel fired, generation halted")
```

She can use that check to set the unreadable forms aside.